A fitness coach compares two video models for her social clips and asks whether choosing the single-photo one would change how long the clips can be, what shape they have, or whether they come with sound.

The QuickDesign skill's model card for `seedance-2.0-i2v` (Seedance 2.0 Image-to-Video), in the anthropics/claude-plugins-community repository, covers each point. According to the card, i2v has the same duration grid as `seedance-2.0-r2v` (Seedance 2.0 reference-to-video), from 4 to 15 seconds, along with the same resolutions and the same aspect ratios. It also supports native audio.

The difference that matters for sound is voice continuity. The card says i2v has no voice continuity primitive, while R2V offers `--reference-audio` for multi-segment videos. If the coach plans a workout video in several segments with one consistent voice, R2V is the model that has that feature.